**Product feedback to Anthropic versus rating Claude's responses**

Letting members rate Claude's responses is tracked apart from letting them send Anthropic product feedback and receive user research invitations. In the Claude Compliance API's effective settings (`GET /v1/compliance/organizations/{organization_id}/settings`), ratings are under `claude_ai_feedback_collection_enabled`. The feedback and research permission is labeled "Product feedback" in the Claude Console and "Product feedback and research" in Claude Team and Enterprise. Allowing it does not ensure feedback goes through, since something like a customer-managed encryption key can still block it. Its entry is `product_feedback_enabled`.